Students using a spreadsheet tutor share a capture of their sheet, and Claude says which cell to click. The school's oversized crest goes along too. Believing that strictness about size applies to a whole request, the developer sends the two pictures separately.

One Claude Messages request is enough. The `oversized_image` setting lives in each image block's `transformations` object, and each block is checked only against its own value:

```json
[
  {
    "type": "image",
    "source": { "type": "base64", "media_type": "image/png", "data": "..." },
    "transformations": { "oversized_image": "error" }
  },
  {
    "type": "image",
    "source": { "type": "base64", "media_type": "image/png", "data": "..." },
    "transformations": { "oversized_image": "downsize" }
  }
]
```

The first block is the capture, whose dimensions matter: if it would be resized, the request gets a 400 `invalid_request_error`. The second is the crest, which Claude may shrink. Omitting the field there has the same effect, since `"downsize"` is the default.